Library patrons keep asking a branch's website assistant whether a book is on the shelf. The developer checks Claude's lookup arguments with hand-written `if` statements and wants a typed definition instead.

The TypeScript SDK (`@anthropic-ai/sdk`) offers `betaZodTool`, which defines a tool for the beta tool runner from a Zod schema. It takes a `name`, a `description`, an `inputSchema` built with `z.object({...})`, and an async `run` function. Fields can carry `.describe(...)` text.

```typescript
import { betaZodTool } from "@anthropic-ai/sdk/helpers/beta/zod";
import { z } from "zod";

const checkShelf = betaZodTool({
  name: "check_shelf",
  description: "Check whether a book is available",
  inputSchema: z.object({
    title: z.string().describe("Book title, e.g., Middlemarch"),
  }),
  run: async ({ title }) => `${title} is on the shelf`,
  eager_input_streaming: true,
});
```

`eager_input_streaming: true` streams tool input as it is generated. Passing it as an option works on SDK 0.136.0 and later. Earlier releases spread it onto the returned tool: `{ ...betaZodTool({...}), eager_input_streaming: true }`.